**Avoiding a repeat tool query to an MCP server**

In a multi-turn conversation on the Claude beta Messages API, the tools an MCP server reported on one turn can be reused on the next. The caller returns the earlier assistant message without editing it, and the API takes the recorded listing for the matching `mcp_toolset` (the definition that configures that server's tools) in place of asking the server once more. The record is the `mcp_tool_listing` content block (`BetaMCPToolListingBlockParam`), which must stay in the message. Its fields are `tools` and `mcp_server_name`, the latter spelled as in `mcp_servers`.

```json
{
  "type": "mcp_tool_listing",
  "mcp_server_name": "calendar",
  "tools": [{"name": "list_events", "input_schema": {"type": "object"}}]
}
```